**Q: My AskUserQuestion options in the Claude Agent SDK only have a label and a description. Where's the preview field?**

It appears only after you enable previews. `AskUserQuestion` is the Claude Agent SDK tool that Claude uses to ask clarifying questions, and by default each of its options contains just `label` and `description`. To get HTML previews in TypeScript, pass this option to `query()`:

```ts
toolConfig: { askUserQuestion: { previewFormat: "html" } }
```

With that setting, options gain a `preview` field, which your code reads as `opt.preview`. The `ask-user-question-previews` demo in the anthropics/claude-agent-sdk-demos repository sets exactly this option in its server. Keep in mind that in that demo Claude leaves the preview off where it wouldn't help, such as yes/no questions, so your UI should handle options without one.